Because the header of the teacher plan already quotes the target standard in full, the summary paragraph below it refers to standards only by code and gist. Three sentences at most must cover the approach, the fact that every tier reads the same text, the prerequisite standard and the forward standard. Codes come from the state's vertical alignment if the state is known; Common Core (CCSS) codes are used for CCSS or CCSS-aligned states, and get a footnote when serving as a proxy for a non-CCSS state. These limits define the Differentiation Overview in the ELA plan of `k12-lesson-differentiation`.